Users of a chess analysis site stare at a spinner while Claude works out why a move was a mistake, and some assume that the page has frozen. The developer considers rotating canned messages such as "Considering the position" to fill the wait.

The Claude API supports something real instead. With thinking, the feature in which Claude reasons through a problem ahead of its answer, an application can stream a summary of that thinking. The site shows the summary as it arrives and then shows the answer. How much of the reasoning appears is up to the developer.

The reasoning comes in `thinking` blocks and the explanation in `text` blocks, so the page can give each its own panel. The layout should tolerate an empty summary panel: with adaptive thinking, Claude thinks only when the request calls for it, and a response can arrive with no `thinking` block.